**Q: My refusal handling only covers ordinary one-off Claude API calls. Batch jobs and agents can't get refused, right?**

They can. Refusals on Claude Platform also show up in batches, threads, compaction and Managed Agents, so a handler written only for one-off calls may miss some of them.

A refusal is a structured response with defined fields, and when it arrives is specified too. Anthropic's "Refusal responses" reference lists those fields, states when a refusal arrives and describes how it shows in each of those four places. For your batch jobs and anything running on Managed Agents, look up how a refusal appears in that feature and write the check for that form.